**Q: What have security executives at Cisco and Microsoft said about AI's effect on cyber defense?**

Anthropic's cybersecurity page quotes one from each company. Anthony Grieco, SVP & Chief Security & Trust Officer at Cisco, said: "AI capabilities have crossed a threshold that fundamentally changes the urgency required to protect critical infrastructure from cyber threats, and there is no going back." Igor Tsyganskiy, EVP of Cybersecurity and Microsoft Research at Microsoft, said: "As we enter a phase where cybersecurity is no longer bound by purely human capacity, the opportunity to use AI responsibly to improve security and reduce risk at scale is unprecedented." Grieco's remark stresses urgency, while Tsyganskiy's stresses the opportunity for responsible use.